**A Plugin your pipeline does not recognize**

Plugins can enter an organization through claude.ai, added there by a member or by an administrator, so a pipeline may find Plugins that it never created. Not having created a Plugin is therefore not a sufficient reason to remove it, and removal is permanent. The Claude platform documentation gives this warning for the Delete Plugin endpoint, `DELETE /v1/organizations/plugins/{plugin_id}`, in the beta organization Plugins API.